Which traffic falls under Enterprise Frontier Safeguards (EFS) depends on the workspace that the traffic uses. Take an application on Claude Models on Google Cloud (Anthropic managed) that is moving to a workspace created for this beta feature. Its setup test requests have to target that workspace. Once the checks are finished and real traffic can begin, each request that needs EFS coverage has to target it as well. In both cases, the value to supply in the request is the new workspace's ID.